**Searching for a second beta header that doesn't exist**

A developer who has built single-agent sessions with Claude Managed Agents (beta) might look for an extra opt-in header before letting a coordinator agent delegate to subagents. There is none to find. Sessions with several agents run under the same header as other Managed Agents calls, and the SDK attaches it automatically to every method under `client.beta.agents` and `client.beta.sessions`. That header is `managed-agents-2026-04-01`.